For a debate league, Rafael runs a bot on a server with no sound hardware. He wants the whole room's sound as one track, each debater separately, and the audio that comes with a share.

In the Zoom Video SDK for Linux, a virtual speaker receives audio on a headless machine. The Zoom plugin's guide in anthropics/knowledge-work-plugins shows the interface `IZoomVideoSDKVirtualAudioSpeaker` with three callbacks:

```cpp
class MySpeaker : public IZoomVideoSDKVirtualAudioSpeaker {
    void onVirtualSpeakerMixedAudioReceived(AudioRawData* data) override {
        // Process or discard audio
    }
    void onVirtualSpeakerOneWayAudioReceived(AudioRawData* data, IZoomVideoSDKUser* user) override {
        // Per-user audio
    }
    void onVirtualSpeakerSharedAudioReceived(AudioRawData* data) override {
        // Share audio
    }
};
```

The first delivers mixed audio. The second delivers per-user audio along with an `IZoomVideoSDKUser*`, which lets Rafael file each debater's sound separately. The third delivers share audio. He assigns the speaker to `session_context.virtualAudioSpeaker` before joining.